The `mcp-tunnel-cert-renew` CronJob handles server certificate renewal when a Claude Enterprise MCP tunnel stack is installed with Helm on the setup token or your own CA option. Set an alert on its failed Jobs. This command prints the certificate's expiry date, assuming the install name `mcp-tunnel`:

```bash
kubectl -n mcp-tunnel get secret mcp-tunnel -o jsonpath='{.data.tls\.crt}' | base64 -d |
  openssl x509 -noout -enddate
```

An install with another name uses that name in place of `mcp-tunnel`.